**How Claude decides to call several tools at once, and how to nudge it**

In the Claude API, parallel tool use means that one assistant response carries several `tool_use` blocks, each asking your application to run a tool. Claude 4 and later models do this by default when a request benefits from multiple tools. The behavior is a tendency that prompting can strengthen: for all Claude models, targeted wording raises the likelihood of parallel calls.

The wording can go in two places. The system prompt covers a whole conversation. For Claude 4 and later models, add this sentence to it:

```text
For maximum efficiency, whenever you need to perform multiple independent operations, invoke all relevant tools simultaneously rather than sequentially.
```

The second place is an individual user message. Compare two ways of asking a weather tool about two cities. "What's the weather in Paris? Also check London." is the phrasing to replace. "Check the weather in Paris and London simultaneously." is the phrasing to use. A message can also name the mechanism outright: "Please use parallel tool calls to get the weather for Paris, London, and Tokyo at the same time."

When the default amount of parallelism falls short, a longer system prompt wrapped in `<use_parallel_tool_calls>` tags is recommended. It repeats the instruction to invoke all relevant tools simultaneously for independent operations, then adds more: prioritize parallel calls whenever possible, issue 3 tool calls in parallel when reading 3 files, always run multiple read-only commands such as `ls` or `list_dir` in parallel, and err on the side of maximizing parallel calls.